**Is there separate trigger troubleshooting for Claude Code GitHub Actions on Foundry?**

*Since we moved off the Claude API to Microsoft Foundry, I assume trigger issues need Foundry-specific fixes. Our `@claude` mention isn't triggering properly.*

They don't. Trigger and CI problems behave the same whether the Claude Code GitHub Action calls the Claude API or goes through Amazon Bedrock, Google Cloud's Agent Platform or Microsoft Foundry. Use the troubleshooting section of the main Claude Code GitHub Actions page, plus the FAQ in the `anthropics/claude-code-action` repository on GitHub. The other common failure type with a cloud provider is an authentication error, which usually means the OpenID Connect (OIDC) sign-in is misconfigured and calls for different checks, such as the `id-token: write` permission.